**Repository connection settings and server-side auto mode**

Connection settings that come only from a repository's Claude Code settings can't be used by auto mode after its checks move to the server. On self-hosted runners (public beta, Team and Enterprise plans), set the ones you trust on the runner too, where they apply to every repository. That covers Amazon Bedrock or Google Cloud settings, and proxy or certificate variables such as `HTTPS_PROXY` or `NODE_EXTRA_CA_CERTS`, which go in the runner's environment variables. Don't set `ANTHROPIC_BASE_URL`, the gateway address, on the runner, because the runner overwrites it.